`inferenceGatewayAutoModeServerChecks` and **Allow Auto mode** are the two settings to turn off if messages fail with server-side Auto mode checks in Claude Desktop on third-party (3P) with an LLM gateway. After both are off, have users restart. This has a cost: while `inferenceGatewayAutoModeServerChecks` is off, Manual shell commands in the Claude tab get no check.